**A Slack channel Bundle Target in the List Bundle Targets example**

The example response for List Bundle Targets, a beta Claude Tag endpoint of the Claude API, shows one Bundle Target for a Slack channel. It has four fields: `id`, the timestamp `created_at`, `slack_channel_id`, and `type` with the value `"slack_channel"`.

```json
{
  "data": [
    {
      "id": "id",
      "created_at": "2019-12-27T18:11:19.117Z",
      "slack_channel_id": "slack_channel_id",
      "type": "slack_channel"
    }
  ],
  "next_page": "next_page"
}
```